Missed defects and false alarms are different mistakes, yet a single percent-correct figure for a Claude API defect detector blends them. Separate measures keep them visible: the fraction of flagged items that are truly defective, the fraction of defective items found, and the fraction of clean items left unflagged. These are precision, recall and specificity, which Claude Platform's eval health checklist prefers to accuracy alone whenever a classification-style eval has both positives and negatives.